**Where Claude Opus 5.6 and Claude Sonnet 5.6 run**

A model on the Claude Platform can be reached through Anthropic's own API or through a cloud platform. The two models that launched on December 21, 2026 shared one list of six platforms:

1. The Claude API
2. Amazon Bedrock (`bedrock-runtime`)
3. Claude Platform on AWS
4. Claude Models on Google Cloud (Anthropic managed)
5. Claude Models on Google Cloud (Google managed)
6. Claude in Microsoft Foundry

The models were built for different jobs. Claude Opus 5.6 (`claude-opus-5-6`) targets long-running agentic coding and knowledge work. Claude Sonnet 5.6 (`claude-sonnet-5-6`) targets well-scoped coding, agent, and enterprise workloads.

Appearing on the list does not settle whether an organization can use Claude Opus 5.6. That model requires 30-day data retention, with one exception: organizations that are eligible to use it with zero data retention (ZDR). Anthropic asked ZDR organizations, and any organization on a cloud platform, to check that they meet the requirement.

Google Cloud takes two entries, and both gained fast mode for Claude Opus 5.6 on launch day. Fast mode returns output faster in exchange for premium pricing, and a developer turns it on with `speed: "fast"`. On Claude Models on Google Cloud (Anthropic managed), the setting gives faster output at premium pricing. On Claude Models on Google Cloud (Google managed), the setting goes on a Messages API request, and Google Cloud sets the prices. A team that is estimating fast mode costs therefore needs to know which of the two offerings its project uses.